**Q: Enterprise Frontier Safeguards is on our roadmap. Does that change where our company's internal Claude usage should live while we set up ZDR for customers?**

Yes. Normally, a company that offers zero data retention (ZDR) to its customers keeps its own usage in a third workspace, account, project or subscription, apart from the eligible group and the ineligible group. If you plan to adopt Enterprise Frontier Safeguards, use a separate organization for your own usage instead, so you move your traffic only once.

Don't create that organization right away. Plan its setup with your Anthropic account team first, because a new organization might start without Legacy ZDR.